**Claude Console account: the entry point to the Claude API**

A Claude Console account is what an organization creates when it wants to build with the Claude API, Anthropic's programming interface for Claude. Once the account exists, the organization uses the Claude Console to create API keys, add users to its team, set up billing, and try Claude on the Workbench. One condition applies to this access: use of the API is subject to Anthropic's Commercial Terms of Service.